Ski resorts press one button in a vendor's dashboard and receive a morning snow report that Claude writes from lift and weather data. Only the vendor writes the instructions, and the dashboard enforces that. The vendor runs on Claude Platform on AWS and wants to know which resorts must pass an eligibility check.

The report is a non-promptable offering, because the product reliably limits the instructions. Who has to be eligible depends on what is offered and where.

- **Enterprise Frontier Safeguards (EFS) on a cloud platform, including Claude Platform on AWS:** start with the requirements for each kind of offering.
- **Zero data retention (ZDR), offered on certain models:** ask your Anthropic account team how the eligibility check applies.

The rule that lets a non-promptable offering serve all of its end customers is stated for EFS on Claude Platform, so the vendor doesn't assume it carries over to either case.